A language-exchange app on Claude Opus 4.7 shows a collapsible "how I worked this out" box above each reply. It crashes now and then, often on short messages like "thanks," because the code reads a reasoning entry that isn't there. The Messages API request contains:

```json
"thinking": {"type": "adaptive", "display": "summarized"}
```

With adaptive thinking, Claude determines whether to think as well as how much. When it skips thinking, the response has no thinking block, not even an empty one. `display` can't force one to appear, since it only sets the text inside blocks that exist. That holds for `"summarized"`, `"omitted"`, `"updates"`, and `"titles"` alike. The app should check for a thinking block first and hide the box when none came back.